An invoice processing worker restarts during maintenance, and its local notes about pending tool requests no longer match what happened. Claude Managed Agents keeps the session's event history, so the client can derive state from it. After opening the stream on each connect or reconnect, the Python reference tool loop (`anthropic` 2.19.0+, Python 3.11+) runs this inside its reconnect loop:

```python
if (await sessions.retrieve(session.id)).status == "terminated":
    break
seen.clear()
calls.clear()
states.clear()
done = False
async for event in sessions.events.list(session.id):
    track(event)
```

`sessions` is the async client's `beta.sessions`, and `track` is the handler that records each event. A terminated session ends the loop. Otherwise the seen event IDs, tracked calls and call states are wiped and rebuilt from the full history, with no reliance on an earlier stream's deliveries. A tool that was running when the process died runs again, so the invoice tools must be safe to repeat.